If Claude Desktop on third-party (3P) reports a configuration warning and a tool has vanished from both the Claude tab and Code sessions, look at the object entries in `disabledBuiltinTools` (supported from 19.9903.0). Two mistakes cause this: the object names a tool other than `WebSearch`, `WebFetch` or a single-site entry, or its `surfaces` array includes neither `"claude"` nor `"code"`. The opposite symptom, Web Fetch still working in every part of the app despite a `WebFetch` object, is expected when the organization routes Web Fetch through its own MCP server.